**Seeing why Claude picked a tool**

Marta maintains a trip-planning assistant for a small travel agency. Sometimes it looks something up when she expected it to answer directly, and sometimes it reads a result differently than she would. Her logs hold only the calls and the final reply.

Extended thinking, used together with tool use on Claude Sonnet 5.5, gives her the missing view. It exposes Claude's step-by-step thinking ahead of the final answer, including how Claude decides which tools to use and how it interprets what they return. With the Anthropic Python SDK, she keeps `tools=tools` in the request and adds:

```python
thinking={"type": "adaptive", "display": "summarized"},
output_config={"effort": "xhigh"},
```

The `"summarized"` setting matters: on this model `display` defaults to `"omitted"`, which leaves thinking blocks with empty text. At lower effort, easy requests may produce no thinking at all.